**New here. Is there a switch to make Claude point to the parts of a fetched page that back up its answer?**

Yes, it's the `citations` field on the web fetch tool definition. Citations are optional for web fetch and start out disabled, so you opt in per tool in your Messages API request:

```json
{
  "type": "web_fetch_20250910",
  "name": "web_fetch",
  "citations": {"enabled": true}
}
```

Once enabled, Claude can cite specific passages from the documents that it fetched. Don't carry over expectations from the web search tool, whose citations are always enabled and need no such setting. The `citations` option is not part of web fetch on Claude Managed Agents.